Member analytics is the toggle in a usage-based Claude Enterprise organization that controls whether members see the hourly view and usage breakdowns in Settings > Usage. Three kinds of roles can switch it on or off: Owners, Primary Owners, and custom roles with the Billing permission set to "Can manage". Whichever of them changes it, the setting takes effect for the whole organization.